The capabilities listed for Claude Opus 5.5, a legacy Opus model, cover size limits and modalities. Its context window holds 1M tokens, and its maximum output is 128K tokens, a figure that applies to the synchronous Messages API. For input, the model accepts both text and images. What it produces is text, so images are an input modality only.